**Q: Claude Code asked me whether to keep going on Fable with usage credits. What happens if I just close the prompt without choosing?**

That consent prompt, which Claude Code can show in interactive sessions, offers two choices: continue on Fable using usage credits, or switch to your default model. Dismissing it has different results depending on when it appeared.

- **While selecting a Fable model with `/model`:** you stay on the model you were already using.
- **In the middle of a session:** Claude Code either ends the turn or carries it on using your default model.

If the prompt appears mid-session and you want a specific outcome, pick one of the two options, since a dismissal can go either way.